Two teams building with the Claude API in the same Claude Console organization may each want a distinct member list and distinct limits on spend and rate. The organization always has a default workspace, and it isn't restricted to that one. Adding a workspace for each team meets the need, since an added workspace can have members, spend limits, and rate limits of its own. Splitting by environment works the same way.